To save time, Darnell zipped the finance team's package and the sales team's package together and tried to upload both for Claude Tag at once. The upload was refused. His second attempt, with one package buried two folders deep, was refused as well.

Both failures come from how the upload treats the plugin manifest, `.claude-plugin/plugin.json`. A plugin is a package of one or more skills. An archive is rejected at upload if it holds more than one `.claude-plugin/plugin.json`, which explains the first attempt. It is also rejected if its `.claude-plugin/plugin.json` is neither at the archive root nor inside a single top-level folder, which explains the second.

Darnell's fix is to make one archive per plugin, put each manifest at the root or exactly one folder down, and upload the archives separately in organization settings.